An appended `role: "system"` message is the way to deliver per-model instructions in a multi-model Claude conversation, on models that accept such messages. The message should say that its instructions replace the last model's. Anything else that must change mid-conversation goes the same route. Editing the top-level `system` or `tools` instead changes content that earlier thinking blocks were minted under, which breaks the Claude API's preserved-thinking prefix check. Switches inside a tool loop are handled differently, since Claude Sonnet 5.5 can ignore these messages there.